Month end is three days away, and a staff accountant at a catering business still has expenses to close, supplier credits to pair with bills and a report to prepare for executives. All of it lives in NetSuite, and he asks a colleague whether Claude has anything built for accounting tasks there.

She points him to the NetSuite SuiteSkills plugin in the Claude marketplace, and specifically to its skill `netsuite-suiteskills-finance`, which is used for Finance and Accounting. Among the items it names are Expense Close Assistant, Match Vendor Credits to Bills, Cash and Liquidity, Executive Financial Reporting, Finance Controls Review and Financial Statement Review.

Three of those names correspond to his open jobs: Expense Close Assistant for the expenses, Match Vendor Credits to Bills for the supplier credits, and Executive Financial Reporting for the report.